**Showing a thinking summary in a chat app**

*I'm building a chatbot on the Claude API and would love to show users what the model is pondering so the pause feels shorter. Will a thinking summary cover that pause?*

It can, depending on the model. A readable summary of the thinking is one of the behaviors that you select with the `display` field on the thinking configuration, and a chat UI is where it fits.

The catch is timing. On some models the summary arrives only when thinking ends, so it fills none of the wait. Check the Thinking documentation for your model, then measure the time until the user first sees anything. That number tells you whether the summary appears during the pause or after it.